**No sandboxes start after a GKE upgrade to 1.37**

When self-hosted Claude Managed Agents sandboxes were never migrated to the Agent Sandbox `v1beta1` API and Google Kubernetes Engine (GKE) has dropped `v1alpha1`, no sandbox pod starts at all. Beginning with the ordinary move to `v1beta1` is the wrong response in this state. The correct path is to recover the cluster with the recovery procedure. The GKE versions that remove `v1alpha1`, and so lead to this case, are 1.37.2-gke.1325000 and later.